**Version history of `Select` bindings in Claude Code lists**

`select:first` and `select:last`, the Claude Code actions that jump to the first and last option of a list, once had a narrower reach. Before v2.1.280, most lists other than list panels such as `/skills`, `/mcp` and `/tasks` ignored Home, End and any custom bindings for those two actions. Paging had a separate limit: before v2.1.283, the `/mcp` tool list paged with fixed PageUp and PageDown keys regardless of your bindings.